A visual-effects house wants an agent to tidy render scripts. One engineer wants it to work on the studio's own machines, another would rather not host anything, and both assume that their Google Cloud setup settles the argument for them.

It doesn't. Claude Managed Agents, including sessions, is available through Claude Models on Google Cloud (Anthropic managed), the Claude API that Anthropic runs and that the studio reaches through its Google Cloud project. Both sandbox options are offered there: cloud sandboxes and self-hosted sandboxes. Each is in beta.

The engineer who favors the studio's machines has one check to make first. The offering publishes a list called "Features not supported", and its entries on memory stores and on workers matter to anyone planning self-hosted sandboxes. Those two entries should be read before the studio commits to that design.